**`/ip-legal:matter-workspace none`**

`/ip-legal:matter-workspace none` is the subcommand of the ip-legal plugin's matter-workspace skill, in Anthropic's claude-for-legal repository, that detaches the user from any active matter (a single client's or engagement's workspace). It sets the `Active matter:` line in the practice-level CLAUDE.md, the plugin's practice profile, to the value below and confirms this with the user.

```
Active matter: none — practice-level context only
```